**One catch block for network trouble and API errors?**

*I want a single place to log failed Claude API requests in my Java service. Do dropped connections and error responses throw unrelated types?*

They share a parent. Whenever a request fails, the Anthropic Java SDK throws a subclass of `AnthropicException`. The causes include a connection failure and an error response from the API, so one handler covers both:

```java
try {
    Message message = client.messages().create(params);
} catch (AnthropicException e) {
    System.out.println("Request failed: " + e);
    throw e;
}
```

These exceptions are unchecked. Your methods need no `throws` clause for them, and the compiler won't remind you to handle them, so add the `catch` yourself. To single out error responses from the API, catch `AnthropicServiceException`, which each of those exceptions extends.